**Writer agent: what it holds and how it is gated**

The writer is the acting agent in the lead, fetcher and writer split of Claude Managed Agents (beta). It reads the lead's task, holds the tools that write files, run commands or change records, and has no web tools. Keep each tool's `permission_policy` on `auto` or `always_ask`, since the lead can forward text that the fetcher drew from untrusted pages. In Python:

```python
tools = [
    {
        "type": "agent_toolset_20260401",
        "default_config": {"enabled": False},
        "configs": [
            {
                "name": "write",
                "enabled": True,
                "permission_policy": {"type": "auto"},
            },
            {
                "name": "bash",
                "enabled": True,
                "permission_policy": {"type": "always_ask"},
            },
        ],
    },
]
```